**List what may pass, not what must be asked**

An approval function that prompts only for certain tool names says yes to whatever you forgot, and to whatever your driver gains next month. Inverting the test fixes this in the computer toolset of the Claude Python and TypeScript SDKs (beta). Let through the four tools that leave the desktop untouched, and route all others to a person with your own `ask_user()`. A `confirm` callable written that way fails closed.

```python
from anthropic.tools.computer import BetaComputerConfirmContext

HARMLESS = {"screenshot", "zoom", "cursor_position", "wait"}

def confirm(context: BetaComputerConfirmContext) -> bool:
    if context.member in HARMLESS:
        return True
    return ask_user(f'Allow the "{context.member}" tool?')
```